An AI summarizer has been live for months at the publishing company where Elif works, yet nobody can say how long its calls take, how many tokens they use, or how often they fail. She has been asked to get those numbers recorded from the code that already exists.

The built-in-metrics skill in the LaunchDarkly plugin for Claude fits her task. It instruments an existing codebase so that LaunchDarkly records config metrics. The plugin's listing names four of them: duration, tokens, success/error, and tool calls. Those cover Elif's three questions about time, token use and failures, and they add tool calls as well. She installs the plugin from the Claude plugin marketplace, signs in to LaunchDarkly when prompted, and either asks Claude to instrument the summarizer or calls the skill directly:

```
/launchdarkly:built-in-metrics
```